**Before locking in a model for a bike-repair helper**

A developer has 150 saved customer questions about slipping chains and squeaky brakes. She plans to skip testing and ship whichever Claude model looks cheapest in Anthropic's "Optimizing for cost and intelligence" guide.

Those comparisons are guidance and carry no guarantee. Many of the benchmarks are public, so models might have seen the tasks in training. The choice of model or effort level needs confirming on her own tasks, and her 150 questions can serve as that evaluation.

In Claude Code, the Claude API skill can automate the search. She runs `/claude-api cost-optimize` first, then runs this command in the directory that holds her evaluation:

```text
/claude-api hillclimb
```

To trust the answer, she holds out a split that the search never reads and repeats the baseline before the first change.